**`input_schema` as an extraction template for images (Claude API, Python)**

A custom tool's `input_schema` can serve as the template for data extracted from an image. The pattern has three steps: define a tool whose schema lists the wanted fields, send the image and a text prompt with that tool, and read the JSON object from the `input` of the `tool_use` content block, the block in which Claude requests a tool call. Below, `message_list` holds the image and prompt, and `nutrition_tool` is the tool definition.

```python
response = client.messages.create(
    model="claude-opus-5-5", max_tokens=4096,
    messages=message_list, tools=[nutrition_tool],
)
if response.stop_reason == "tool_use":
    block = next(
        (b for b in response.content if b.type == "tool_use"), response.content[-1]
    )
    if block.type == "tool_use":
        print(block.input)
```